**A proxy value that works in one place and fails in another**

Tomasz schedules a nightly cron job that starts Claude Code. He set `HTTPS_PROXY` to `proxy.example.com:8080`, with no `http://` in front, and the job starts. He is about to copy that short form into his team's setup notes.

He shouldn't. With Claude Code v2.1.327 or later, some starts go ahead on an `HTTPS_PROXY` value that lacks `http://`, where neither standard input nor standard output is a terminal. That is the case when cron, an SDK, or Claude Desktop starts Claude Code. A working cron job therefore doesn't show that the same value is acceptable in every session.

The proxy value should be written as a complete URL, even if a plain `host:port` works in some sessions:

```bash
export HTTPS_PROXY=http://proxy.example.com:8080
```